An engineer inherits a fleet-telematics agent that runs on an SDK tool runner and is asked whether it already avoids re-sending the conversation on every Claude API call. Reading the application code gives no answer.

The feature in question is a message thread, requested through the `thread` field, which lets calls after a conversation's first carry only new messages. Two checks establish whether it is working.

First, inspect a request as it was sent. Some SDK helpers and tool runners add `thread` themselves, so the field can be present even though the code never mentions it.

Second, look at the byte size of a conversation's second request to confirm that the API accepted `thread`. An organization's settings aren't visible from within a session, so this confirmation comes before any timing is run.